**Q: Projects, Skills, Connectors: what would each actually do for a nonprofit using Claude?**

Anthropic's webinar "Claude for Nonprofits: Moving Your Workflow Beyond Chat" gives one example for each of these steps past chat:

- **Project:** it holds the team's grant context, so no one has to re-explain the program.
- **Skill:** it codifies the team's best prompt, so everyone gets the good version.
- **Connector:** it pulls donor data straight from where that data originates, instead of relying on a pasted CSV.

The webinar describes the progression from chat through these three steps as a ladder, and demonstrates it live.